Two styles of sending a request divide the Java, Rust, PHP and Ruby quickstarts for the Claude API. PHP and Ruby state the model, max tokens and messages right at the call: `$client->messages->create(...)` in PHP, `client.messages.create(...)` in Ruby. Java and Rust prepare a separate object first and then submit it through the method `messages()`. That object is `MessageCreateParams`, completed by `.build()`, as in this Anthropic Rust SDK code for `claude-opus-5-6`:

```rust
let params = MessageCreateParams::builder()
    .model(Model::ClaudeOpus5_6)
    .max_tokens(1000)
    .messages([MessageParam::user("Explain tides briefly.")])
    .build();
let message = client.messages().create(params).await?;
```